**Upgrade checklist: re-estimating costs after moving an agent from Claude Opus 4.6 to Claude Opus 5.6**

Token counts measured on Claude Opus 4.6 don't transfer to Claude Opus 5.6. Work through these checks before trusting an old spreadsheet.

- [ ] **Recount your prompts.** Tokens are the pieces of text a model processes. Claude 4.7 and later models, along with Claude Mythos Preview (`claude-mythos-preview`), use a newer tokenizer that yields approximately 30 percent more tokens than earlier models for identical text. Language and content type also affect the count, so run representative requests through Token counting with the ID of the model you will use.
- [ ] **Update the rates.** Claude Opus 4.6 costs $5 per million input tokens and $25 per million output tokens. Claude Opus 5.6 costs $4 and $20.
- [ ] **Replace the cache read price.** It is $0.50 per million tokens on Claude Opus 4.6 and $0.20 on Claude Opus 5.6, which is 0.05 times the latter's input rate. As a sanity check, a one-hour Claude Managed Agents session on Claude Opus 5.6 with 50,000 input and 15,000 output tokens costs $0.58 USD uncached. With 40,000 of the input tokens read from cache it costs $0.428: $0.04 uncached input, $0.008 cache reads, $0.30 output and $0.08 runtime.
- [ ] **Test cheaper configurations.** Claude Opus 5.6 is the place to start for most agent workloads. From that baseline, try reducing the effort level or switching to Claude Sonnet 5.6 or Claude Haiku 5.5, and judge each option by cost per completed task.
- [ ] **Compare with real usage.** The Claude API bills actual monthly usage in USD, by credit card or invoice. Usage tracking in the Claude Console shows whether the new estimate holds.